**Which saved workflow a `/<name>` command runs in Claude Code**

When a project and your home directory each contain a workflow script under one name, the `/<name>` command runs the project's copy from `.claude/workflows/`. A workflow here is a script that spawns and coordinates many subagents. Saved workflows load as Claude Code starts up, on the condition that workflows are on. For a script you want to reach from any project on the machine, the place to save it is `~/.claude/workflows/`.